**Why a model name alone does not confirm support**

Knowing that a Claude model can have a summary written while the chat continues on one platform says nothing certain about another. Each platform keeps its own list of eligible models, ranging in size from 7 on Microsoft Foundry (hosted on Azure) up to 18 on the Claude API. No platform offers the capability beyond beta, and it works only with select models. The Messages API feature in question is background compaction, often called async compaction.